An engineer at a veterinary scheduling company plans to try out new-user registration directly on the connector that clinics already use in Claude. Sign-up with Claude from a connector (beta) lists a different arrangement as a prerequisite: a test server. This is a copy of the connector and of its authorization server, one that the listing doesn't use.

A particular person is needed as well. For testing and review, there must be a Console Admin who manages the listing on claude.ai with the same Claude account. If the company's Claude Console Admin is the CTO while a marketer manages the listing under another account, that condition isn't met. The team should line up one account holding both responsibilities and deploy the copy before testing begins.